**Where to look when a Zoom co-browsing integration breaks**

An agent who can't connect, fields that stay unmasked, failed token generation, an SDK that won't load and a session that doesn't reconnect after a refresh are all frequent Zoom Cobrowse SDK problems, handled in a guide called Common Issues. Questions about `Access-Control-Allow-Origin` or `Content-Security-Policy` headers, or about same-origin and cross-origin iframes, belong to the CORS and CSP guide (CSP means Content Security Policy). Both guides come with the `zoom-cobrowse-sdk` skill of the partner-built Zoom plugin in anthropics/knowledge-work-plugins on GitHub.